The `alg` header of a Claude Code self-hosted session token names its signature algorithm. `ES256`, for instance, means ECDSA on the P-256 curve with SHA-256. A verifying service rejects any token whose `alg` isn't ES256, ES384, or ES512. It then fetches Anthropic's JSON Web Key Set (JWKS) and checks the signature with the key whose `kid` equals the `kid` in the token header. The token comes from `CLAUDE_CODE_SESSION_ACCESS_TOKEN` in self-hosted environments, which are in public beta on Team and Enterprise plans.